Reporting only the best of five seeds can make a fragile prediction look solid. Against PD-L1, Protenix supported natural PD-1 on a single seed, avelumab's variable region on one or two, and BMS-936559's heavy–linker–light construct on no seed at all, where its top ipSAE interface confidence was 0.46. Two binders were consistent throughout: every seed of fast ESMFold2, full ESMFold2 and Protenix placed the engineered PD-1 and the de novo binder DBL2_02 on the target. Anthropic's Binder Gauntlet back-tests page reports this seed-level breakdown as a caution about best-of-five scoring.